Where a token came from, which app it identifies and whom it is meant for are all recorded in an Okta `client_credentials` access token used for Claude API Workload Identity Federation. Okta records the origin as the authorization server's issuer URL and the app as its Client ID. The intended recipient is taken from the audience setting on the custom authorization server, and Anthropic compares it with one fixed value, `https://api.anthropic.com`. In that order, the three claims are named `iss`, `sub` and `aud`.